On the train home, a clinic's software developer tries to start a coding job from his phone and finds he can't. A colleague in infrastructure suggests hosting the sessions on the clinic's own servers.

Neither path is open. Their Claude Enterprise organization has the HIPAA configuration applied, which brings sessions on a member's own computer under the Business Associate Agreement (BAA) with Anthropic. While it is applied, no feature that runs a session in the cloud or controls one remotely is available. That rules out Claude Code cloud sessions (such as those started from Claude Code on the web or Claude Desktop), Claude Code in the Claude mobile app, Cowork in the cloud, and self-hosted environments.

Local mode remains: Claude Code in the terminal, plus the Code tab and Cowork in Claude Desktop once an Owner turns each on.